A law firm's IT administrator has just cloned a repository for the lawyers and needs to tell them which practice areas are available and where the list of installable packages is kept.

Anthropic's Claude for Legal repository (anthropics/claude-for-legal) has twelve plugin directories at its top level: `commercial-legal`, `corporate-legal`, `employment-legal`, `privacy-legal`, `product-legal`, `regulatory-legal`, `ai-governance-legal`, `ip-legal`, `litigation-legal`, `legal-clinic`, `law-student` and `legal-builder-hub`. The plugin registry is the file `.claude-plugin/marketplace.json`.

In Claude Code, the lawyers add the repository as a marketplace, using its absolute path or a GitHub URL, and install the plugins that match their practice:

```bash
/plugin marketplace add <path-to-this-repo>
/plugin install commercial-legal@claude-for-legal
/plugin install corporate-legal@claude-for-legal
```